An astronomy club's telescope assistant books long exposures through a tool, and the application answers each booking call with `status: "running"`. The developer set the server-side trimming of old tool output to be aggressive, yet those particular calls remain in context. He wonders which setting he has missed.

He has missed none. Tool result clearing (`clear_tool_uses_20250919`), a strategy of the Claude API's context editing beta (header `context-management-2025-06-27`), has five configuration options: `trigger`, `keep`, `clear_at_least`, `exclude_tools` and `clear_tool_inputs`. Not one of them clears a tool call that was answered with `status: "running"`, and not one clears that call's results. Lowering the threshold in `trigger` or shrinking `keep` changes how other tool interactions are handled but leaves these calls alone. The protection also needs no entry in `exclude_tools`, the list of tool names that are never cleared.